**Retry or resume an incomplete Claude generation?**

Recovery code that receives an incomplete response has two choices on Claude 4.6 and later models and Claude Mythos Preview. If this is error or incomplete-response handling and retrying costs the user experience nothing, send the request again. Otherwise, resume through the user message, including the text where the output ended:

```text
Your previous response was interrupted and ended with `[previous_response]`. Continue from where you left off.
```

Sending the partial output back as the last assistant turn, called prefill, produces a 400 error on these models. The user-message approach is the migration for continuations.